**Long shell commands through the bash tool**

*My coding agent runs a test suite that takes minutes through Anthropic's bash tool. I execute that tool on my side, so surely I can reply with `status: "running"`?*

Running it yourself isn't the test. On the Messages API, calls to Anthropic-schema client tools can't be async, and that group includes the bash, text editor, memory and computer use tools. Give the agent a custom tool for the slow commands:

```json
{
  "name": "run_tests",
  "description": "Run the test suite of one package. A run takes minutes.",
  "input_schema": { "type": "object", "properties": { "package": { "type": "string" } }, "required": ["package"] }
}
```

With the wait tool (`wait_20261101`) also declared, you can answer a `run_tests` call with a running result and send the outcome later.